**I'd guess that in single-agent-loop-kit's support desk, any subagent answer that fails schema validation just throws an error. Is that how `run_subagent_as_tool` behaves?**

Only for an empty answer. The function, in `app/subagents.py` of the support-desk example, checks each subagent result against `app/subagent_response.schema.json` and handles the two failure cases differently. A result that does not fit the schema is still passed on, but it is marked low confidence and carries a caveat. An empty result is treated as an error. This behavior arrived with the v1 change of the as-tool run, which calls the `diagnostics` subagent as the tool `diagnose_device`.